Configuring the Skills Cookbook from claude-cookbooks takes one required setting and allows one optional setting. The required one is the API key, which goes in the `.env` file. The optional one, meant for advanced examples if a proxy is in use, is a base URL shown as `https://api.anthropic.com`. In skills/CLAUDE.md the two variables are named `ANTHROPIC_API_KEY` and `ANTHROPIC_BASE_URL`:

```bash
ANTHROPIC_API_KEY=your-api-key-here
ANTHROPIC_BASE_URL=https://api.anthropic.com  # If using proxy
```